A programming instructor wants a short example to show students how an innocent-looking code cleanup can slow down a web service, even though the code still asks for the same data.

The sample incident record INC-2101 in Anthropic's "Ship Your First Managed Agent" workshop (GitHub repository anthropics/cwc-workshops) fits the lesson. In this fictional incident, dated 2026-02-11, the root cause was commit 5d0c7aa, a refactor that moved a batched `cart_items` query inside a per-cart loop. A batched query fetches many rows in one trip to the database; inside the loop it ran over and over. As the record puts it, "One query per request became one query per item."

This is the N+1 query pattern. The incident was filed under cart p99 latency, the response time at the 99th percentile, which suffered once the extra queries began.